Before letting an assistant near the project's public issue tracker, a cautious repository administrator wants to see exactly which tools it has been granted.

For the review-issue command in the anthropics/claude-cookbooks GitHub repository, the answer is at the top of `.claude/commands/review-issue.md`. The frontmatter, the block of settings between `---` lines, has an `allowed-tools` entry:

```
allowed-tools: Bash(gh issue view:*), Bash(gh issue list:*), Bash(gh issue comment:*), Bash(gh issue edit:*), Bash(gh issue close:*), Read, Glob, Grep, AskUserQuestion
```

Five of the entries are `gh issue` subcommands of the GitHub CLI run through Bash: view, list, comment, edit and close. The other four are Read, Glob, Grep and AskUserQuestion. The list matches the command's work, which includes viewing an issue, reading files the issue mentions, asking the user for approval with AskUserQuestion, and then commenting, labeling or closing.